**Briefing: Claude inside the Epilepsy Foundation's own teams**

The Epilepsy Foundation runs Sage, a public epilepsy assistant powered by Claude, and has also built Claude into its staff's work. The points below reflect what Chief Technology and Innovations Officer David-Alexandre Jost told Anthropic.

*Grant writing.* Jost put together an AWS Imagine grant submission about Sage in a single day. He had used Claude daily for about six months, so by then, he said, it already had the context of how he talks about Sage's technical pieces and thinks about its strategy. His estimate: "Without Claude, I would have likely had to spend 4x as much time on this grant." Speed was not the only value in his view. The day went into shaping a strong story about Sage rather than staring at a blank page, and he was taking the lessons back to the core and development teams.

*Status of the rollout.* Jost called the internal rollout a trial to see how Claude fits for adoption across the organization. IT governance to support it was already in place.

*Next step.* He wanted broader AI fluency. The plan was to use the courses available for nonprofits and to teach the core and development teams to build context in Projects, share that context, and work more collaboratively instead of everyone starting from scratch.

*Sensitive data.* Asked what lets the Foundation keep expanding what AI touches, Jost pointed to its decision to build on AWS and to governance. The environment can comply with HIPAA and other requirements. Within it, the Foundation decides what personal or health information gets shared, how it is stored, and whether developers or researchers can access it.